The CTO of a customer-support software company runs separate Workspaces for production and for a lab team, all under a Claude API organization with zero data retention (ZDR). The lab wants 30 days of retention to use Claude Fable 5.1, a Covered Model that requires it. He hesitates, worried that saying yes would end ZDR for production as well.

The effect is limited to the Workspace that is changed. While data retention is on for a Workspace in the Claude Console, the organization's zero data retention no longer applies to that Workspace, and other Workspaces aren't affected. He can select the lab Workspace on the **Data retention** page (platform.claude.com/settings/privacy) and enable "Standard data retention (30-day retention)" there. Production stays under ZDR, while the lab Workspace is outside ZDR for as long as retention remains on.